Mei grades a quiz automatically and wants Claude's reply to begin with the letter of its choice. She has been hunting for the letter in free-form sentences with a fragile pattern match.

Prefill in the Claude Messages API addresses this on models that support it. When the final entry in `messages` has the `assistant` role, the response continues immediately from that content, which constrains part of what the model writes:

```json
[
  {"role": "user", "content": "What's the Greek name for Sun? (A) Sol (B) Helios (C) Sun"},
  {"role": "assistant", "content": "The best answer is ("}
]
```

The response picks up right after the opening parenthesis. Mei has to confirm support before relying on the technique: on models that don't support prefill, a `POST /v1/messages` request ending with a partial `assistant` response returns a 400 error.